**Keeping survey inputs and outputs in one place**

Segments by team and tenure reflect the real organization when Claude Cowork has the org roster next to the survey export. The way to arrange this is to collect the inputs in one local folder and point Claude at it. An example is People / engagement-Q2, holding engagement-q2-export.csv, org-roster-apr.csv, and q1-people-brief.docx (the previous cycle's brief). Claude reads those files and saves the new People brief and action plan beside them. This folder is called the working folder.